**`effort`: two ways in, one way out**

`effort` in the `model` object of a Claude Managed Agents agent may be sent as a level string or as an object with a `type` key. These two `model` values request the same level:

```json
{"id": "claude-opus-5-6", "effort": "high"}
```

```json
{"id": "claude-opus-5-6", "effort": {"type": "high"}}
```

Whichever form the request uses, the response to creating or updating the agent echoes the setting in object form.